**We switched everyone to Manual mode, so the provider's safety review is out of the picture now, right?**

Not entirely. On an LLM gateway deployment of Claude Desktop 19.28495.1 or later, it depends on which tab the session is in. A session in the Claude tab that runs in **Manual** mode asks the model provider behind your gateway for the same safety review that Auto mode sessions ask for, where the provider judges Claude's actions and returns a decision, called a verdict, on each one. Code sessions behave differently: in **Manual** mode they don't request a review of shell commands. So your Manual mode users in the Claude tab still generate review requests, while Manual mode users in Code don't for their shell commands.